**Who stands behind a marketplace plugin**

When Anthropic has verified a developer's identity, plugins from that developer show the Verified developer tier in the Claude marketplace. One listing with this tier is the plugin of authentication skills categorized under Engineering, APIs and Code, whose subjects include integration, migration from other providers and security review. Its name is Descope.